**Do all my tools become `running` tools once I adopt async?**

*Newcomer here. My coding agent has `run_tests`, which takes minutes, plus a few tools that return instantly. I assumed async is all or nothing.*

The choice is made per call, and nothing in a tool's definition changes. Anthropic's example Python async tool loop for the Claude Messages API shows the split. When Claude calls `run_tests`, the loop starts the tests and replies right away with a running result:

```json
{"type": "tool_result", "tool_use_id": "toolu_01", "content": "Job 12 started.", "status": "running"}
```

When Claude calls a quick tool, the loop replies right away with that tool's final result, even if the tests are still going. Both replies are immediate, but only the slow tool's outcome comes later.